**A startup error when file backups meet an external transcript store**

If a Claude Agent SDK app throws at startup once a `SessionStore` (the adapter that mirrors transcripts to your own backend) is attached, check whether the app also enables file backups. Those backups go directly to local disk and never reach the store, so the SDK refuses to run with both features. The conflicting feature is file checkpointing: look for `enable_file_checkpointing` in Python options or `enableFileCheckpointing` in TypeScript options.